Before each nightly run, the developer of a library cataloging tool wants a small Python script that prints whether the chosen model can answer straight away, with no reasoning step. Until now she has found out by sending a test prompt and watching for a failure.

The Models API in Anthropic's Python SDK answers without a trial message:

```python
client = anthropic.Anthropic()

model = client.models.retrieve("claude-haiku-5-5")

if model.capabilities:
    types = model.capabilities.thinking.types
    print("disabled:", types.disabled.supported)
    print("between_tools:", types.between_tools.supported)
```

`client.models.retrieve` fetches the record for Claude Haiku 5.5, and the `if model.capabilities:` guard runs before anything nested is read. The two printed flags match the two `thinking.type` values that turn off thinking (Claude's reasoning before an answer) on the Messages API. She should send only a value whose `supported` flag is true, because one marked `false` produces a 400 error.